Suppose a customer has two Claude organizations and asks for your app's charges to land on the second one. Sending them straight back to approve won't do it, because the only organization on offer is the one currently linked. The existing link has to end first, and a new link follows. This unlink-and-relink sequence is how an organization move works in Linked billing, within Claude Platform OAuth. Plan with the beta status in mind: the service is prerelease, may be unsuitable for production, and can change its endpoints, parameters, and behavior.